# Decision guide: thread or session in Managed Agents?

A Managed Agents session in the Claude API (beta) contains execution threads, and some questions are answered by the thread while others belong to the session. Use the need to pick the place.

**You want to archive one thread.** Call Archive Session Thread, `POST /v1/sessions/{session_id}/threads/{thread_id}/archive`. The thread is addressed through its session, so supply both string ids in the path. You may also send `anthropic-version` as a string, `anthropic-beta` as an array of beta names and `anthropic-workspace-id` as a string. All three headers are optional for this endpoint.

**You want to see what a single thread has cost.** Read the thread's `usage.list_cost`, a running total priced at public list rates. Be ready for it to be missing, because it appears only once cost tracking is available for that thread.

**You want to compare spending with a budget.** Read the session's `usage.list_cost`. Enforcement uses that number, and it is the authoritative one. Adding up thread costs gives a different result for two reasons: the session total includes session runtime, and each figure is rounded separately to the nearest cent.

**You want to know which model an advisor uses.** Look at the thread whose `agent` has `type: "advisor"` and read its `model` field, the advisor model id. That object is a platform advisor roster entry, meaning a model that the primary thread of the session may consult mid-turn.

**You want the multiagent roster.** Go to `Session.agent`, because a thread's `type: "agent"` snapshot leaves the roster out.